A cost estimate that applies the requested model's price list to every token will be wrong whenever a different model runs part of a Claude Messages API call. The price that applies to an attempt belongs to whichever model ran that attempt. The response's `usage.iterations` array has an entry per attempt, each with a `model` and token counts, and an entry of type `fallback_message` shows that a fallback model ran. This per-attempt billing is how server-side fallback, the beta feature set through the `fallbacks` field, is charged.